A malware analysis service has its own rules for declined requests. Paying customers get a second try on one Claude model, trial users get a different one, and some jobs go to a human queue.

Logic this specific calls for writing your own retry, one of three ways to handle fallback on the Claude API. Fallback means sending a refused request to another model. The service detects the refusal, a response with `stop_reason` set to `refusal`, and its own code decides where the request goes next.

The trade-off is that the team writes that code themselves. They also redeem fallback credit on the retry, which avoids paying for a second cache write. Teams with no custom rules can choose server-side fallback, where the API retries inside one request, or client-side fallback, a single setting on the SDK client. Both of those are in beta.